**Q: I'm thinking of taking Claude Academy's intro MCP course this weekend. I know a bit of Python. Is that enough, or do I need to set anything else up first?**

Basic Python programming experience is one of four prerequisites for "Introduction to Model Context Protocol" on Claude Academy. The course also expects an understanding of async/await patterns and familiarity with API concepts. The fourth item is something to obtain rather than learn: an Anthropic API key, which is needed for the chat application you run in later lessons. If async/await or API concepts are unfamiliar, review them before starting, and have the key ready for those later lessons.